**I'm new here. When my browser agent pauses to ask a teammate, what information does she need on screen?**

Give her three items: the member (the action Claude wants to run), the URL of the page, and the input of the call. This applies to the `confirm` callable in Claude's beta browser toolset, in the Python and TypeScript SDKs.

Escape two of them before display. The URL and the input may both hold text that came from the web page, so every character outside printable ASCII has to be escaped. In Python, a small helper does it:

```python
import json

def shown(value: object) -> str:
    return json.dumps(value, ensure_ascii=True, indent=2)
```

Inside `confirm`, call `shown(context.input.to_dict())` for the input and `shown(context.tab_url)` for the URL when the tab has one.